Auditing one particular action, gating it, intercepting it or rendering it all require that the developer's harness can recognize the action and read its arguments. In an agent built on the Claude API, where the harness is the code that handles Claude's tool calls, a shell command string is opaque and looks alike for every action. An action-specific hook with typed arguments enables those four operations, and the harness gets one when the action is promoted to a dedicated tool.